**Q: What financial ties must investigators disclose per Anthropic's clinical-trial-protocol skill? Dollar thresholds?**

Four categories of disclosable financial interest appear in the clinical-trial-protocol skill from Anthropic's life-sciences repository, in a conflict-of-interest policy written per 21 CFR Part 54 (Financial Disclosure by Clinical Investigators):

1. Compensation to the investigator where any payment is tied to study outcome
2. A proprietary interest in the product, such as a patent, trademark, copyright or licensing
3. An equity interest in the sponsor exceeding $50,000
4. Significant payments of other sorts, exceeding $25,000 annually, for services not directly related to the study

Dollar thresholds are attached only to the last two categories. The skill lists outcome-tied compensation and proprietary interests without an amount.